**Invoking plugin agents from Claude Code commands**

Plugin agents can be triggered by a command in the same Claude Code plugin. According to Anthropic's plugin-dev command-development reference, the command names the agent in its prompt and Claude automatically uses the Task tool to launch it. The agent must be defined in the plugin's `agents/` directory, and it has access to the same plugin resources. The reference's example begins like this:

```markdown
---
description: Deep analysis using plugin agent
argument-hint: [file-path]
---

Initiate deep code analysis of @$1 using the code-analyzer agent.
```